A Slack member with no connected Claude account can ask Claude Tag for help in a group DM, a direct message among several people, as long as the organization hasn't restricted who can use Claude. The limits that cap that member's one-to-one DMs don't carry over to the group DM. To narrow who can ask, an Owner turns on **Restrict to your organization** (Team plan) or **Restrict to roles with Claude Tag access** (Enterprise plan), which covers group DMs as well.